The Cloudglue plugin for Claude, made by Aviary Inc., includes a pair of search tools and a pair of segmentation tools among its ten tools. The search tools are `search_video_moments` and `search_video_summaries`. The segmentation tools are `segment_video_camera_shots` and `segment_video_chapters`. All four belong to a plugin that analyzes, searches, and extracts structured data from video collections.